A developer building an internal dashboard charts which outside services people disconnect from their Claude chats. His chart has a single bar, labelled "unspecified", and he has spent an hour hunting for a parsing bug.

His code is fine. The data comes from the Claude Compliance API activity feed (GET `/v1/compliance/activities`), where a `claude_chat_sync_source_deleted` activity records that a sync source, a connection bringing external content into Claude chats, was disconnected. On deletion events the `provider` field is always `unspecified`, so it never reveals which service backed the source.

What the deletion activity does give is `claude_chat_sync_source_id`, the tagged ID of the source that was removed. The `claude_chat_sync_source_created` activity carries an ID field of the same name next to a `provider` such as `github` or `slack`, so he can look up the provider there by matching the ID.